**`sandbox required but unavailable`**

`sandbox required but unavailable` is the error Claude Code gives when it exits at startup because Bash sandboxing, which limits Claude's shell commands, can't start in a session that requires it. One such session is any with the `sandbox.failIfUnavailable` setting on. The message states a reason, for example a missing `bubblewrap` or `socat` package, and that reason is what you fix. On native Windows or WSL1, run Claude Code in WSL2.